After a trade show, a business development rep for a catering company comes home with a batch of new contacts and a few possible deals. None of them are in HubSpot yet, and she also needs to know what deserves her attention first tomorrow morning.

Two skills in the HubSpot Sales plugin for Claude apply here. The first is contact import: the plugin can import both contacts and deals into HubSpot, so her trade show leads can be brought into the CRM from Claude. The second is the daily brief, which the plugin's marketplace listing describes as "a prioritised morning brief."

She would use the import to get the new people and deals into HubSpot, then get the brief at the start of her day. Because the brief is prioritised, it addresses her question of what comes first.